The effective ceiling is the connector tool access level left for a Claude Enterprise member after their custom role grants are combined and compared with the organization-wide tool policy. It limits the member's personal per-tool approval menu, whose options are "Always allow," "Needs approval," and "Blocked," plus "Always ask" if that option is available. A ceiling of "Always ask" removes both "Always allow" and "Always ask" from the menu. A ceiling of "Blocked" grays the tool out.